Deal size, vendor leverage and a team's risk tolerance all change what the right numbers are for SaaS contract terms. For that reason, Anthropic's commercial-legal plugin leaves it to each team to record its stance on six items: deprecation notice, subprocessor approval rights, SLA thresholds, data export rights, acceptable price escalators and auto-renewal notice windows. They go in a `SaaS positions` section under `## Playbook` for the matching side, which the saas-msa-review skill looks up because it has no defaults of its own.